The only internet-facing machine at a drone-survey firm sits on an edge node with no route to SPIRE Server. The firm wants that machine to publish its signing keys so that Anthropic can verify tokens from its report-drafting service, which calls the Claude API through Workload Identity Federation.

The SPIRE OIDC Discovery Provider, which serves those keys, has two ways to obtain them. A `server_api` block connects it to SPIRE Server's privileged API socket, and the provider must be able to reach it:

```text
server_api {
    address = "unix:///run/spire/sockets/private/api.sock"
}
```

That fails on the edge node. The firm should configure a `workload_api` block, with `socket_path` and `trust_domain`, which gets the bundle through a SPIRE Agent's Workload API. The same choice fits when the provider should not have access to the Server API at all.